The worker prompt of the math-proof plugin's siege skill is a fixed text. It tells the worker to read its task file DIR/{Q}.md first, to write its answer to DIR/{Q}.answer.md as it goes, and, whatever the outcome, to make this the file's exact last line:

```
=== END OF ANSWER {Q} ===
```

DIR is the run directory and {Q} is the query file stem, for example round2_q3, extra_q1, r3_q2 or r3_verify. The prompt closes with the problem statement, reproduced verbatim for reference.